# Self-test: predict what happens with `org:admin` credentials

Each case involves the `ant` CLI or the Workload Identity Federation (WIF) Admin API on Claude Platform, whose endpoints require a token with the `org:admin` scope.

**1. A GitHub Actions job runs two `ant` commands, configured by environment variables, with one identity token.**
Anthropic rejects the second. Each command exchanges the token anew, and by default a token with a `jti` claim, which GitHub Actions tokens carry, is accepted only once. A federation profile caches the access token between commands.

**2. The federation rule is enabled for two workspaces, and the job passes `--workspace-id` to `ant`.**
The flag never reaches the token exchange. Unlike the SDK, the CLI also forwards `ANTHROPIC_WORKSPACE_ID` only through a federation profile. Set `workspace_id` in such a profile and name the profile in `ANTHROPIC_PROFILE`. Rules enabled for all workspaces need the same treatment.

**3. An `org:admin` rule has `subject_prefix` `repo:my-org/my-repo:*`, and a stranger opens a pull request from a fork.**
The run matches and could mint an admin token. Without a trailing `*` the match is exact, so pin a protected branch: `repo:my-org/my-repo:ref:refs/heads/main`.

**4. You run `ant auth login --profile admin --admin`, then use `ant` in a second shell.**
It can run as an admin. The flag adds `org:admin` to the requested scopes, extending the sign-in from one workspace to the organization, and `admin` becomes the active profile in other shells until cleanup switches it back.

**5. After `This organization doesn't allow signing in without an API key`, you sign in with `--scope "org:admin"` in place of `--admin`, then try to call Claude.**
That token can't call Claude, although it can manage the organization.